**We're on a Team plan and Claude Tag is silent in our Slack channels. Did I skip a billing step?**

Check whether your usage balance is funded. Channel work in Claude Tag bills to the organization's usage balance, and a Team plan has no usage balance until it's funded. Claude won't respond in channels until then.

On a Team plan this step is required before anything runs, and it has two parts. First, buy credits at `claude.ai/admin-settings/usage`. Then set a spend limit, the cap on how much of that balance Claude Tag can use each month, at `claude.ai/admin-settings/usage/claude-tag`.